With an organization's Inference hooks configuration set to fail open, a request goes ahead uninspected when no verdict can be obtained. The Claude Compliance API feed at `GET /v1/compliance/activities` shows why in a `reason` field whose value is `"endpoint_timeout"`, `"endpoint_error"`, `"internal_error"` or `"unspecified"`. The entry is an `inference_hooks_request_failed_open` activity. Per-request activities like this one are not recorded while the Inference hooks circuit breaker is tripped.